Session streaming in a Claude Code self-hosted environment uses server-sent events over HTTPS. Any proxy in the path therefore must not buffer responses. These responses are long-lived, and a proxy may be the cause when a runner (the program executing cloud sessions on your hosts) picks up a session but Claude never answers the first message. Self-hosted environments are in public beta on Team and Enterprise plans and are off by default.